Every call from a recipe-planning assistant to its pantry database tools comes back as HTTP 500. The stack runs under Docker Compose, and one container's log contains this line:

```
No ingress rules were defined
```

The product uses MCP tunnels on Claude Platform (research preview), and the message comes from cloudflared, the component that connects outward to the tunnel edge. It means cloudflared has no local target, so it has nowhere to hand the incoming requests.

Two additions to the cloudflared service solve this. Give it the local address as an argument:

```
--url http://localhost:8080
```

Then set its network mode to the proxy service, named `mcp-proxy`:

```yaml
network_mode: "service:mcp-proxy"
```

Both settings go on the cloudflared service, and the fix for this 500 error includes the two together.